**What makes Claude decide to retrieve a URL?**

*My support bot has a lookup tool that returns ticket text, and tickets often contain links. With web fetch in the Messages API request, can those links lead to a fetch, or only ones the user types?*

Both can. Web fetch, the server tool that retrieves webpages and PDFs, gets called when the request points at a specific page or document. On supported models such as `claude-opus-5-6`, that includes a URL given in the conversation and a URL that appeared in a previous tool result. A message like "Summarize this article: `<url>`" triggers a fetch. Claude cannot fetch a URL that appears only in its own output. Consider the data exfiltration risk before enabling the tool where Claude handles untrusted input alongside sensitive data.